Passing a first review does not guarantee a permanent listing for an MCP (Model Context Protocol) server, Skill folder, plugin, app, container, or dataset offered to Claude users. Anthropic keeps reviewing listed items for safety, security, and compatibility, and it may ask a developer to resolve compliance problems as a condition of remaining. When the requirements later change, listed items have to meet the new ones too. These terms come from the Anthropic Software Directory Policy, which calls such items "Software" and calls Anthropic's directories, repositories, surfaces, and similar offerings "Directories."